**What the SDK thread helper puts on the wire**

The thread helper in Anthropic's SDKs builds the requests for message threads, a beta feature of the Messages API. Every request that uses the thread gets the `message-threads-2026-08-12` beta header from the helper. Turn one goes out as a create request. Later turns go out as continue requests, which hold just the new messages and omit `system` and `tools`. The two `thread` values that the helper switches between are:

```
"thread": {"type": "create"}
"thread": {"type": "continue", "previous_message_id": "<previous id>"}
```